**Prompt caching and preserved thinking overlap**

Prompt caching on the Claude API is disturbed by most of the same edits that invalidate preserved thinking, the check on replayed `thinking` blocks in models such as Claude Haiku 5.5 and Claude Fable 5.1. An edit that makes reasoning stale usually restarts the cache as well, so repairing it tends to show up in cache-hit numbers. A harness that is already append-only for the sake of caching incurs no extra cost to keep its reasoning valid.